# `traces.max_content_bytes` across SDK languages

`traces.max_content_bytes` controls the maximum content per OpenTelemetry span in the Anthropic SDK. It matters in Full content mode, where spans include prompts and responses and hold up to 0.75 MB by default. Several languages spell it differently:

```text
TypeScript, Java, PHP:  traces.maxContentBytes
C#:                     Traces.MaxContentBytes
Go:                     option.WithOpenTelemetryTracesMaxContentBytes()
```

Content beyond the limit is shortened, and the span gets `anthropic.content.truncated` set to `true`.